The Sentry autofix quickstart (`managed-agents/sentry-autofix` in the anthropics/claude-quickstarts GitHub repository) runs a Claude Managed Agents session that fixes a Sentry error and opens a pull request. Its agent's shell has no per-command approval, since nobody watches a session that a webhook started, so the pull request is the checkpoint. The sandbox also reads error text that anyone able to send the service a request can write. Four measures bound what an injected instruction could do: a ruleset on the base branch, a host server that opens the pull request, credentials held outside the sandbox, and no route out of the environment.